Fatima manages software for a small trading firm and keeps an inventory of what each add-on to Claude is able to call. A colleague wanted blockchain lookups, so she needed the complete list before approving it.

The Etherscan connector's page in the Claude marketplace lists 17 tools. Fifteen have names beginning with `get_`, and the other two are `render_etherscan_widget` and `resolve_ens_name`:

```
get_block_by_timestamp
get_contract_abi
get_contract_creation
get_contract_source
get_gas_oracle
get_internal_transactions
get_logs
get_native_balance
get_supported_chains
get_token_transfers
get_transaction_by_hash
get_transaction_receipt
get_transaction_receipt_status
get_transaction_status
get_transactions
render_etherscan_widget
resolve_ens_name
```

Fatima can copy those names into her inventory. The listing states that every tool is read-only: it retrieves public blockchain data and never signs transactions, moves funds or modifies state.